A climbing gym's stored token is still labeled "test2". The developer wants a clearer label and worries that a one-field change will wipe the hosts and the token itself.

It won't. When you update a credential through the Claude Tag API (beta; Claude Enterprise organizations only), every top-level field that you leave out keeps its value. This body, sent to `POST /v1/organizations/claude_tag/bundles/{bundle_id}/credentials/{credential_id}`, replaces only the name:

```json
{"display_name": "Member check-ins"}
```

The two list fields need more care. A sent `allowed_hosts` or `path_prefixes` replaces the entire list and is never merged with the stored entries. If the gym later opens a second check-in host, the update has to name the old host and the new one. That update also has to include the secret, because the credential would then match new requests.